# Questions about layering context features on the Claude API

**Can one session use tool-result clearing, compaction and memory at once?**
Yes. Clearing removes old tool outputs, compaction summarizes the conversation, and the memory tool keeps notes in external storage. A Python demo in the Claude Cookbook, published March 20, 2026, had all three active. Its request passed `betas=["context-management-2025-06-27", "compact-2026-01-12"]` and placed the clearing edit and the compaction edit together in the `"edits"` array of `context_management`.

**How much did context shrink?**
At turn 4 the research agent held 169,938 tokens, and at turn 6 it held 4,901. Between them, on turn 5, clearing removed 2 tool results worth about 81,993 tokens, and compaction put a summary of about 2,839 tokens in place of the earlier turns.

**Did the agent finish its task?**
It completed in 13 turns after reading eight review files. The log recorded 10 context events, a peak of 169,938 tokens and a final context of 13,749 tokens. These figures came from thresholds tuned for demonstration.

**What guided the agent's note-taking?**
The task prompt did. It asked for two batches of reading with a note recorded after each one before continuing, plus a comparative summary saved to `/memories` for later sessions.

**Which memory commands appeared?**
There were three. `view` inspected the `/memories` directory at the start and later reopened a notes file. `create` wrote `batch1_notes.md`, `batch2_notes.md` and `comparative_summary.md`. Near the end, `str_replace` updated the summary file.